**Empty diffs for notebooks under `nbstripout`**

A notebook managed with `nbstripout` that shows nothing in a Claude Code diff is behaving as version 2.1.348, released December 15, 2026, intended. Files altered by a repository's own git filters lost their displayed content in that release when the session was sandboxed, running in the cloud, or using Remote Control. The part of Claude Code that changed was the diff view in those sessions.